**Access to self-hosted Claude Managed Agents**

Self-hosted Claude Managed Agents is available by request, and the request goes to your Anthropic account team. Some Claude Console organizations have already been granted access. A member of one of those organizations doesn't need to ask again: they sign in to the Claude Console at https://platform.claude.com and switch to the organization that holds the access.